**Servers refuse to start after migrations added tables**

*Docker Compose, self-hosted Claude Managed Agents. Our DBA set up one role for migrations and another for the servers. What setting did I miss? We also run a Kubernetes cluster, so I need that name too.*

The servers need privileges on new tables in order to start. When migrations run under a separate database role, you have to name the role that the servers use, and this step is part of every upgrade.

The setting depends on the platform:

* On Docker Compose, set `store.migrate_grant_to` in `compose.config.yaml`.
* On Kubernetes, set `migrate.grantTo` in the server values file.

In both, the value is the servers' role rather than the migration role. Make the change in the new release's files.